PlaceCall, the Claude marketplace plugin that phones businesses with an AI caller, calls US phone numbers only. Within the United States it has a further limit: it does not call numbers in five states. Those states are Indiana, Louisiana, Minnesota, Montana and Nebraska, as named in the plugin's listing.